**The analyst in the assistant-ui Managed Agents quickstart wrote a file for me, but I see no download chip, only my upload. What's broken?**

The likely cause is a parameter that your organization doesn't have yet. Deliverables that the analyst writes to `/mnt/session/outputs/` are meant to come back as download chips through this call:

```ts
files.list({ scope_id })
```

The quickstart's README says that `scope_id` is newer than the rest of the API and is not enabled on every organization yet. Where it isn't, the call returns `400 unknown field scope_id`. The code in `session-files.ts` catches that error, and the app shows the upload chips without the download chips. The route and the membership check are written to the documented shape, so download chips start working once the parameter reaches your organization.